**Profile messages load, plain ones don't**

*Odd one. With our Enterprise Admin API key on Claude Platform, flagged messages tied to a user profile read fine, yet the ones without a profile come back 404. Shouldn't those be easier?*

Check whether your code still attaches `anthropic-user-profile-id` on those reads. In the beta Safety Cases API, when you use a key that can read user-profile messages, the right header depends on each message. For one that wasn't sent with a user profile, leave the header out, because a read that sends an ID returns a 404 error.

Decide per request: include the matching user profile ID for a message sent with a user profile, and send no header for any other message.